**Where the provider switch goes**

Fatima typed the cloud provider settings into her terminal on the runner host, and new sessions ignored them. In Claude Code self-hosted environments (public beta, Team and Enterprise plans), the variables belong in the environment of the runner, the process that executes sessions. She sets them in the container spec or service unit, then restarts the runner. For on-demand runners, they go on the workload that the `spawn-runner` hook starts.

Set exactly one provider's variables, with your own region and project ID. For Amazon Bedrock:

```bash
export CLAUDE_CODE_USE_BEDROCK=1
export AWS_REGION=us-east-1
```

For Google Cloud's Agent Platform, formerly Vertex AI:

```bash
export CLAUDE_CODE_USE_VERTEX=1
export CLOUD_ML_REGION=global
export ANTHROPIC_VERTEX_PROJECT_ID=YOUR-PROJECT-ID
```

Every runner in the environment needs the same configuration, and these runners should start with `--confine-repo-settings enforce` after a trial in the default `warn` mode.